**Handover memo: taking over our self-hosted Claude Managed Agents service**

Welcome to the rotation. These are the refusal behaviors that you will meet while operating the service.

**An idle session doesn't always mean success.** When a turn is refused, Claude Managed Agents halts that turn and the session becomes idle. If a user reports that the agent quit midway, check for a refusal before you look for a crash. Our handler flags the turn when either `stop_reason.type` or `stop_details.type` on the `session.status_idle` event is `refusal`.

**Repeated alerts may describe one incident.** Several of our agents use async tools. In those sessions a refusal can be reported again by idle events that come afterward. Three alerts from one session are not necessarily three refused turns, so compare them before you escalate. The governing rules are in Anthropic's "Script and thread rules for async tools".

**Self-hosting gives us an option.** Because we run the self-hosted form of Claude Managed Agents, our server is able to request a fallback model on our behalf, meaning another model that can take over a refused request. The feature's name is Model fallback, which is the term to search for when you want its setup.

**Field definitions live in the API reference.** Before you change the event parser, open `beta/sessions/events` in the Claude API reference and read the two refusal schemas there: `beta_managed_agents_session_refusal` and `beta_managed_agents_session_refusal_stop_details`. Build the parser's types from those definitions instead of from one captured event, since a single sample may show the refusal in just one of the two fields.